Grain, the meeting capture and transcription tool in the Claude marketplace, gives Claude five tools for listing and retrieving meetings. Two of them list meetings, and three fetch a meeting, its notes or its transcript:

```
list_meetings
list_attended_meetings
fetch_meeting
fetch_meeting_notes
fetch_meeting_transcript
```

These five are part of a longer set of tools named on Grain's marketplace listing.